**`←` and `/exit` in a background session**

`←` on an empty prompt and the `/exit` command both detach you from a Claude Code background session and return you to agent view, the research-preview list of sessions that `claude agents` opens. The destination is agent view whether you opened the session from its row there or from your shell with this command:

```bash
claude attach <id>
```